**Q: Surely Terraform would complain about two credentials?**

*We're migrating to federation. I assumed I could leave the old `ANTHROPIC_AUTH_TOKEN` exported in the job, and that the Anthropic Terraform provider would flag a conflict if it mattered.*

It won't flag anything. When `ANTHROPIC_API_KEY` or `ANTHROPIC_AUTH_TOKEN` is set, that variable takes precedence over a profile (a saved credential configuration, such as a federation profile selected with `ANTHROPIC_PROFILE`), and the provider prints no warning. Your job would keep authenticating to the Claude API with the old token while appearing migrated. Take the variable out of the job or shell that runs Terraform. The one exception is a provider block that sets the `profile` argument, because such a block ignores every other credential in the environment.